No fresh eval run is normally needed to state the outcome of `/claude-api hillclimb` on a Claude-powered app. The baseline's test score and the best variant's test score were both recorded during the rounds, and their difference is the headline. (The optional three-way split is the exception, since its held-back test slice is run at the end, and an unsplit eval gives only a **directional** whole-set delta.) The code returned to the user is the version that won on test.